Grace's biotech team sends its Claude Code inference to Amazon Bedrock through a Claude apps gateway. Her proxy only accepts named destinations, and she assumes a special mode is needed to make the Bedrock calls pass.

For this traffic, none is needed. On a gateway with `HTTPS_PROXY` set, these requests hand the hostname to the proxy by default:

- Amazon Bedrock upstreams
- Claude Platform on AWS upstreams
- Claude Models on Google Cloud (Anthropic managed) upstreams
- Google Cloud's Agent Platform upstreams
- Microsoft Foundry upstreams
- Google group lookups

An upstream is a destination where the gateway sends inference. Proxy-only egress (v2.1.277 or later), the mode that sends hostnames to the proxy unresolved, leaves all six unchanged. Grace allows her Bedrock hosts in the proxy by name. Other traffic differs: `provider: anthropic` upstreams connect by checked IP address by default.